**Waiting for the `allow` echo without stalling other calls**

The `allow` echo is the server's repetition, on the Claude Managed Agents event stream, of a `user.tool_confirmation` that approved a custom tool call. Its arrival can be held back until the same turn's earlier tool calls have been answered. A client should not suspend all work while it waits. Keep answering those earlier calls, and run the approved tool when its echo shows up.